Every pitch from a full baseball season goes into one request when a fantasy-league app asks Claude for draft advice. The call comes back with a 400 `invalid_request_error` reading "prompt is too long". The developer shrinks `max_tokens`, retries and gets the same error.

That message from the Claude API is about the input alone: the play-by-play data is already larger than the model's context window, which is all the text the model can reference while responding, its own reply included. Every model returns this error in that situation, and a smaller output allowance does nothing because the input is the part that overflows.

The input has to shrink until it fits, for example by sending per-player totals in place of raw pitches. The token counting API can estimate the request's token usage before it is sent.